Forty nearly identical settings blocks clutter the config file of a podcast-editing assistant: one for each action on a hosted audio service, and only one of them differs from the rest.

The MCP connector, a beta Messages API feature that links Claude to remote Model Context Protocol (MCP) servers, needs no such repetition. Its `mcp_toolset` entry in the `tools` array has two optional objects. Whatever is written in `default_config` applies to every tool in the set. The `configs` object holds the exceptions: each key is a tool name, each value is a configuration object, and those values override the defaults. Below, `defer_loading: true` keeps tool descriptions from being sent to the model initially (it is used with the tool search tool), and one tool opts out.

```json
{
  "type": "mcp_toolset",
  "mcp_server_name": "audio-mcp",
  "default_config": { "defer_loading": true },
  "configs": {
    "trim_clip": { "defer_loading": false }
  }
}
```